Python is the language of the Promptfoo prompt functions in the end-to-end evaluation of Anthropic's claude-cookbooks Retrieval Augmented Generation (RAG) cookbook. A prompt function here is one that returns the prompt and leaves the API call to Promptfoo. Writing these functions in Python lets them reuse a class that RAG needs, which is `VectorDB`, defined in the file `vectordb.py`.